**Where is the advisor tool in the Go SDK?**

*I call Claude through `client.Messages.New` with web search and bash declared in `ToolUnionParam`. I figured the advisor tool would be declared the same way on the same call, but I can't find a struct for it alongside the others.*

The advisor tool lives in the beta namespace of the Anthropic Go SDK. Its struct is `BetaAdvisorTool20260301Param`, and you use it on `client.Beta.Messages.New`. Look for the `Beta` prefix when searching the SDK's types. The rest of the name follows the usual convention for Anthropic-defined tools, with a version suffix (`20260301`) and a `Param` ending. A request that includes the advisor has to move from your current `client.Messages.New` call to the beta client method.